Priya leads product at a small meal-planning startup, and her engineers use an AI coding agent for much of their daily work. She wants the agent to help with the Mixpanel side of the job too: adding event tracking to new features, building dashboards, and handling experiments.

The Claude marketplace lists a plugin for this, named Mixpanel. Its listing describes it as "Mixpanel skills for AI coding agents" and names five areas that the skills cover: analytics, dashboards, experiments, lexicon, and tracking implementation. Priya's three needs match three of those areas directly.

The listing is marked "Anthropic verified" and sits at https://claude.com/marketplace/plugins/mixpanel. It also says what the plugin works with: the Mixpanel MCP server or the mixpanel-headless SDK. Priya can send her engineers that address, along with those two names.